**Exact beta string for 300k batch output in Java?**

*Claude Java SDK, Message Batches. I can't recall the spelling or the date suffix.*

The string is `output-300k-2026-03-24`. Pass it to `.addBeta(...)` on the outer `BatchCreateParams` builder, and batch requests may then set `max_tokens` as high as 300,000:

```java
BatchCreateParams.builder()
    .addBeta("output-300k-2026-03-24")
```

Two conditions apply. The beta takes effect only on supported models, and Claude Opus 5.6 and Claude Sonnet 5.6 are not among them. Also, since this is a beta feature, the batch has to be submitted through `client.beta().messages().batches()`, with `BatchCreateParams` imported from `com.anthropic.models.beta.messages.batches`.